Gabriel inherited an old inventory tool with no tests. His habit is to duplicate the whole folder before letting any assistant touch it, then compare the copies by hand. He wants nothing written until he has agreed to it.

**Manual** permission mode in the Claude desktop app's **Code** tab gives him that control over Claude Code. The permission mode, visible in the row under the prompt box, sets whether Claude waits for approval. In Manual mode, Claude proposes each change and applies it only after approval. Gabriel sees a diff showing exactly what will change, buttons to approve or decline each change, and real-time updates as Claude works through the request. A Pro, Max, Ultra, Team, or Enterprise subscription is required for the Code tab.